# Annotated snippet: a Python helper that re-adds the wait tool

This helper is for Claude Messages API conversations that use async tools without a message thread, where a mid-conversation `tool_removal` block has withdrawn the wait tool.

```python
def restore_wait_tool(messages):
    # Call when the last entry of messages is a user message.
    messages.append({
        "role": "system",
        "content": [
            {
                "type": "tool_addition",
                "tool": {"type": "tool_reference", "name": "wait"},
            }
        ],
    })
```

**When to call it.** The trigger is the 400 error `must leave the wait tool available after its last message`. The API requires the wait tool to be available after the final message whenever `messages` include a running result (`status: "running"` on a `tool_result`) or a late result (one that follows an earlier result of the same call). The requirement outlasts the calls themselves: it applies even when all of them have ended.

**Placement.** The `system` message goes at the end of `messages`, after the last `user` message. The helper appends to the stored history because, without a thread, the message has to appear in later requests too. On a message thread, the block goes in the continue request that sends the result.

**Precondition.** `tools` must still hold the wait tool's entry. The block only points at that entry, since `tool_addition` is unable to define the wait tool.

**Where it has no effect.** If an earlier `tool_addition` block defined a custom tool named `wait`, that tool replaced the wait tool, and this reference won't bring the original back. First rename the custom tool in every block that defines it and in its earlier calls in `messages`. Deleting the defining block also works, provided that Claude never called the custom tool.